**Paying for speed with money or with thinking time**

Claude Code offers two ways to get answers sooner. One has the model think less, with the risk of weaker results on complex tasks; this is a lower effort level. The other leaves quality unchanged and cuts latency in exchange for a higher cost; this is fast mode, toggled with `/fast` on supported models. For a simple task where the quickest possible reply is the goal, both can be applied at once.